Tracing a family tree can keep a genealogy agent busy all afternoon in its sandbox. The developer's workaround for the expiring customer credential is a small local proxy that swaps headers mid-run, and it keeps breaking.

No proxy is needed. With Linked billing, a beta feature of Claude Platform OAuth, a customer's access token bills only that customer and lasts at most 1 hour. The Anthropic SDK, Claude Code, and the Claude Agent SDK can all read that token from a credentials file in a configuration profile.

For a profile named `customer`, the back end writes the token to `credentials/customer.json` in the sandbox's configuration directory before the agent starts. Right after every refresh, it writes the file again with the new token. The SDK picks up each new token without a restart, so the research session carries on. Only the access token goes into the sandbox, and the refresh token stays on the back end.